**The `environment` block of the tunnel `setup` service**

The `environment` block of the `setup` service, in the programmatic-access compose file for MCP tunnels on Claude Platform (research preview), lists five variable names that are passed through to the setup component:

```yaml
environment:
  - TUNNEL_ID
  - ANTHROPIC_FEDERATION_RULE_ID
  - ANTHROPIC_ORGANIZATION_ID
  - ANTHROPIC_WORKSPACE_ID
  - ANTHROPIC_IDENTITY_TOKEN
```

The federation rule ID has the form `fdrl_...`. `TUNNEL_ID` stays unset when setup should create the tunnel, and `ANTHROPIC_WORKSPACE_ID` is needed when the rule is scoped to a workspace other than the organization's default.